`anthropic_beta_workspace`, a data source in the Anthropic Terraform provider, exposes eleven read-only attributes: `archived_at`, `compartment_id`, `created_at`, `data_residency`, `display_color`, `external_key_id`, `id`, `inference_data_privacy`, `name`, `tags` and `user_profile_id`. They are separate from the data source's arguments, which are the required `workspace_id` and the optional `betas`.